**My spouse just left the service and we have two kids, one of whom gets special education support. A friend mentioned the Military and Veteran Family Assistant for Claude, but I assumed it only handles job hunting. Is that right?**

No, employment is only one of its topics. The Military and Veteran Family Assistant connector, an add-on that gives Claude a reviewed list of programs for military and veteran families, can help with child care, schools and special education, jobs and training, food, kids' programs and more. It also points you to where to start and tells you how to reach each program. The connector is currently in pilot, and its local resources cover the Hampton Roads region of Virginia, alongside programs that work from anywhere.